**Q: Does the Claude Tag API hide or block runner pools entirely? I'm new and saw the word "restricted."**

Most pool operations work normally in the Claude Tag API (beta, Claude Enterprise organizations only). You can put a Slack channel or workspace on a self-hosted runner pool that every member may use by setting `environment_id` to the pool's `ccpool_` ID.

A restricted pool is one that only some members may use, and it isn't hidden. Reading a channel or workspace on such a pool returns the `ccpool_` ID like any other. Sending that ID back to the channel or workspace that stores it leaves the environment unchanged. What fails, with `400` and `runner_pool_restricted`, is putting a level on a restricted pool or changing or clearing its environment once it's there.